`host.arch`, `os.type`, `os.version`, and `process.owner` are resource attributes on Cowork's exported OpenTelemetry events that describe the host. `host.arch` gives the host architecture, for example `arm64`. `os.type` gives the operating system type, for example `darwin`, and `os.version` holds the operating system version string. `process.owner` records the operating-system login name. All Cowork events include them. OpenTelemetry monitoring for Cowork is available to Team and Enterprise plans.